At a manufacturing plant, the script that supplies the model credential always asks the engineer to type a one-time code. The administrator wonders what happens when a token runs out in the middle of a long working session.

Claude Desktop on 3P (Claude Desktop in third-party mode) controls this with `inferenceCredentialHelperSilentRefreshEnabled`, shown as "Re-run helper for silent refresh" and available since version 1.10628.0. It is a boolean that defaults to `true`. When the credential expires mid-session, the app runs the credential helper, the executable set in `inferenceCredentialHelper`, again to recover silently. That suits scripts that work unattended. This plant's script cannot run without user input, so the administrator sets the key to `false`.

The key is consent required. A bootstrap-delivered value applies only after user approval, unless machine-scoped device management set that server's address or `trustBootstrapDelivery` overrides it; MDM, local-file and Enterprise Admin Console values need no approval.